**Trusted organizations for sandboxes**

**Trusted organizations for sandboxes** is a list that may appear on your plan's **Capabilities** page. If the page shows it, you can use it to allow API keys in Claude Code cloud sessions from only the organizations you name. Its reach extends further, to Cowork cloud sessions, Claude Tag, and code execution in Claude chats. Add only organizations you trust, because malicious code in a sandbox could send data to them.